A corporate archivist has been asked to bring years of old company photographs into a searchable system, and his manager wants to know whether the job will take weeks or most of a year.

Anthropic's case study on Wedia Group covers this kind of backlog. Wedia provides digital asset management (DAM) software and uses Claude to analyze and describe images automatically. Its Claude-powered system enables rapid ingestion of legacy image libraries, meaning existing collections brought into the DAM. According to the case study, what previously took 6 months of manual work could be completed in 2 weeks.

The case study does not give the size of the library behind that comparison, so the archivist presents it as Wedia's reported result and not as an estimate for his own collection.